An easy mistake is to attach the beta header only in the function that requests a summary and leave it off the function that sends ordinary chat turns. After Claude has summarized a conversation, those ordinary turns carry a signed `compaction` block in `messages`, and any request containing that block must include the header as well. For on-demand compaction, the Claude API beta that produces the block, the required header value is `compact-2026-09-04`.